A researcher has built a system in which one coordinating agent hands work to several helper agents over the Model Context Protocol (MCP) and needs to hear when each helper finishes. She wants to argue that the protocol should have dedicated support for setups like hers, but two community groups look relevant.

Evaluating agent-backed MCP use cases and a possible Agents Extension belongs to the Agents IG, a related MCP group, and is out of scope for the MCP Tasks and Events Working Group. The two meet in the middle: agent-as-tool, remote-agent, and supervisor/sub-agent patterns depend on Tasks, MCP's durable asynchronous execution, and on task completion notifications. The Agents IG provides use cases and requirements, while the Tasks and Events Working Group owns the protocol surface. Her supervisor/sub-agent use case goes to the IG; the protocol design for completion notifications sits with the Working Group.